**Python: one handler that tells rate limiting from overload**

*Hi all! I'm using the Python SDK for the Claude API and want different handling when I'm rate limited versus when the API is overloaded. What's a tidy way to write that using error names?*

Catch `anthropic.APIStatusError`, the Python class for non-2xx HTTP responses, and compare its `.type` property, which holds the API error type string. Here `client` is your SDK client:

```python
try:
    msg = client.messages.create(...)
except anthropic.APIStatusError as e:
    if e.type == "rate_limit_error":
        ...  # handle rate limiting
    elif e.type == "overloaded_error":
        ...  # handle overload
```

The first branch runs for rate limiting (HTTP 429) and the second for overload (HTTP 529). Since the comparison uses the type name, no status codes or message matching appear in the handler.